**Metadata that an MRTR retry must still carry**

A client that retries a request after gathering input for a Model Context Protocol (MCP) server cannot drop the request metadata it sent the first time. Under the 2026-07-28 specification, the required metadata fields are a MUST on each request, including both halves of a Multi Round-Trip Requests (MRTR) exchange. The specification's MRTR examples leave them out only for brevity. Keys such as `io.modelcontextprotocol/clientCapabilities`, `io.modelcontextprotocol/clientInfo` and `io.modelcontextprotocol/protocolVersion` make up this metadata, which lives in `_meta`.